# Comparison: three size limits on `SDKUserMessage` data in the TypeScript Agent SDK

Claude Code caps three kinds of data on the TypeScript Agent SDK's `SDKUserMessage`, and it reacts differently when each cap is reached.

**Discarded entirely: `pasted_content`.** This field (Agent SDK v0.3.277 or later) sends what a user pasted into your prompt UI, as one string or content-block array per paste. Claude Code adds each entry's text after the typed text, in order, possibly inside `<pasted_content>` tags. Count the entries and the content blocks inside them together: above 1,000, the whole field is ignored. Non-text blocks are ignored at any count, so put images and documents in `message.content`.

**Cut short: `resourceLinks`.** When an MCP tool's result has `resource_link` blocks, `tool_use_result` (the tool's structured output) includes this array of `SDKMcpResourceLink` entries, on Agent SDK v0.3.257 or later. It is what an app should use to display returned files, in preference to the lines of text that Claude receives in the `tool_result` block. The array holds up to 50 links per result and stops growing at 64 KiB of serialized JSON. It is left out for results without links and for results from subagents.

**Replaced by a flag: `structuredContent`.** From Claude Code v2.1.287, an MCP tool's `structuredContent` that exceeds 1,048,576 characters of serialized JSON is left off `tool_use_result`, and `structuredContentOmitted: true` appears instead. In-process SDK server tools aren't subject to the cap and deliver the full object. For a tool that declares an MCP Apps `ui://` resource in its `tools/list` entry, the limit is 8,388,608 characters on v2.1.295 or later, with no cap before that version.